**Q: I'm hesitant to set `clear_tool_results_above_tokens` on the `commerce-agents` merchant agent. Won't it wipe old tool results out of the history I've saved?**

It won't. With `clear_tool_results_above_tokens` set, each turn-loop call in `merchant_agent_runtime` asks the API to clear old tool results from the API's own copy of a long conversation. This is server-side context editing, and the stored `messages` list stays untouched. The setting applies to turn-loop calls only: the analysis delegate, which runs behind `run_analysis`, has a short conversation that never carries it.